**`Tool(param:value)` permission rules in Claude Code**

`Tool(param:value)` is a syntax for Claude Code permission rules, added in version 2.1.178 on June 15, 2026. A rule written this way matches a tool's input parameters, and it supports the `*` wildcard. One example targets the `model` parameter of the Agent tool and can be used to block Opus subagents:

```
Agent(model:opus)
```